**What to have ready before leaving `v1alpha1`**

An operator who manages a GKE cluster with Argo CD or another automated sync must switch it off, and leave it off until the sync's source reflects the migration edits. That operator also needs cluster administrator rights and a suitable Helm: version 3, or 4.1.1 and up. On the product side, the self-hosted Claude Managed Agents server has to be on the latest release, with the matching archive at hand and its images pushed. Together these are the requirements for moving sandboxes from Agent Sandbox `v1alpha1` to `v1beta1`.